**My response validator assumes every `server_tool_use` block from Claude's code execution tool has a matching result in the same response. Safe assumption?**

Not if the request also defines client tools, meaning tools your application runs itself. When a model such as `claude-opus-5-6` calls one of those alongside code execution, the Claude API sends back the code execution call with its result missing. Relax the validator so that it accepts this state.

To get the outstanding result, run your client tools and send their `tool_result` blocks in the next request. The code execution result is delivered in a later response, and only after that step. Don't write a `tool_result` for the code execution call: the API runs those commands server-side and supplies their results itself.